With the upgrade guide open, a developer at a used-car pricing site is about to run its Helm commands top to bottom to get the latest self-hosted Claude Managed Agents release. Then he notices that Google Kubernetes Engine (GKE) has already taken the cluster to 1.36.3-gke.1767000, while his sandboxes still use the Agent Sandbox add-on's older `v1alpha1` API.

From that GKE version on, the order changes. He upgrades the server chart, `cma-server`, first. He then skips the guide's `helm upgrade` for the sandbox chart, `cma-sandboxes`, and follows the migration path for his GKE version in its place:

- **1.36.3-gke.1767000 or later, but before 1.37.2-gke.1325000:** GKE serves both APIs and unmoved sandboxes can break, so he holds upgrades and moves to `v1beta1` immediately.
- **1.37.2-gke.1325000 or later:** GKE removes `v1alpha1`, so he recovers the cluster and doesn't start with the move.